**Briefing: review and control of AI-authored code at League**

**Context.** League, a medium-sized North American company, has spent almost 12 years building software for health plans and providers. Roughly 98% of its code is AI-authored, according to Anthropic's customer Q&A with the company. Its leaders described three ways that this work is kept under control.

**Engineer sign-off.** League's engineers run as many as fifty agents at once on a single problem through Swarm, the orchestration layer that League built on Claude Code. An agent takes a real piece of the build, writes the code, runs the tests and opens a pull request, which is a proposed change awaiting review. Jordan Christensen, SVP of Data and AI Engineering, said the agents go unwatched because nothing ships until an engineer reviews it and signs off.

**Reviewable units.** CEO Dan Galperin described a system that rewrites the prompts of League's AI agents automatically. He called it a small machine-learning system rather than a feature: it spans four codebases in two languages, must convert a critique of a bad answer into an actual edit, and must be kept from producing a prompt that aces the test cases but fails on real work. After an exploratory session with Fable running parallel agents, which left the biggest transcript anyone at League has on disk, the team split the implementation into eight stacked pull requests rather than "one unreviewable blob." All eight merged, roughly 48,000 lines across 271 files.

**Administrative controls.** Security is League's first question on everything, Galperin said. League can tier model access, manage which connectors are available and to whom, and set its boundaries. He said Claude Security "has been excellent," called the spend and usage transparency the best League has seen in this market, and credited Anthropic with understanding regulated industries.